**Q: Nimble plugin for Claude: one skill or several? What's the split?**

Two skills, designed to complement each other. The first is the Web Expert, which is for getting data right away. The second is the Agent Builder, which is for creating structured extraction workflows that can be reused and that run at scale. A practical way to choose between them is to ask whether the data is needed once and now, which points to the Web Expert, or whether the same extraction should become a repeatable workflow, which points to the Agent Builder. Both ship together in the Nimble plugin in the Claude marketplace.